**Personal storage and shared storage in Claude artifacts**

Personal storage and shared storage are the two ways a Claude artifact keeps data between sessions. With personal storage, each user has private data, so entries in a journal artifact are visible only to their author. With shared storage, all users see and work with one set of data, like the scores on a game leaderboard. The artifact's builder decides which data goes where, so check whether shared storage is in use before you enter anything sensitive. Storage is available on Pro, Max, Ultra, Team, and Enterprise plans, on the web and Claude Desktop.